`"jwks": { "type": "discovery" }` puts an Anthropic federation issuer in discovery mode, and it is valid for both Microsoft Entra token versions used with Claude API Workload Identity Federation. The v1.0 issuer URL, `https://sts.windows.net/<TENANT_ID>/`, and the v2.0 issuer URL, `https://login.microsoftonline.com/<TENANT_ID>/v2.0`, share one JWKS. The relevant fields for a v1.0 issuer look like this:

```json
"issuer_url": "https://sts.windows.net/<TENANT_ID>/",
"jwks": { "type": "discovery" }
```

The `issuer_url` must still equal the token's `iss` claim exactly.